To get more than 128K output tokens from Claude Opus 4.6, two conditions must hold together. The work has to go through the Message Batches API, since 128K is the cap for synchronous Messages API calls. It also has to carry a beta header, because the extended limit of up to 300K tokens is still in beta. The header to send is `output-300k-2026-03-24`.